Changing a service account's role through the Claude API's beta organization API means identifying two things: which workspace, and which service account. Both identifiers go in the URL path as strings. The workspace's ID follows `/v1/organizations/workspaces/` and is the parameter `workspace_id`. The service account's ID follows `/service_accounts/` and is the parameter `service_account_id`. Together they make up the full set of path parameters for the POST endpoint Update Service Account Workspace Member.